A food-delivery company keeps its Slack setup for Claude in Terraform. The courier-support team now wants to look after its own channel by hand, and the platform engineer must hand it over without wiping anything.

Claude Tag, whose API is in beta for Claude Enterprise organizations only, governs Claude's behavior in Slack. Anthropic's Terraform provider manages a channel through the `anthropic_beta_claude_tag_slack_channel` resource. Destroying that resource would remove the channel and its data, so the handover needs a `removed` block. The engineer replaces the resource block with one that sets `destroy = false`:

```hcl
removed {
  from = anthropic_beta_claude_tag_slack_channel.courier_support

  lifecycle {
    destroy = false
  }
}
```

After `terraform apply`, Terraform no longer manages the channel, and the channel stays in Claude Tag. Any `anthropic_beta_claude_tag_bundle_target` resources for the channel need the same treatment before the apply.